**Q: While debugging I noticed our Claude traffic on Google Cloud hits URLs with two different endings, `:rawPredict` and `:streamRawPredict`. Is one of them a bug?**

**A:** Both endings are expected. Claude Models on Google Cloud (Google managed) receives requests at an Agent Platform endpoint URL, and the suffix depends on whether the request streams:

- `:rawPredict` ends the URL for a request that doesn't stream.
- `:streamRawPredict` takes its place for a streaming request.

Seeing both is normal for an application that mixes streaming and non-streaming calls. If you build URLs yourself with cURL, choose the suffix that matches the kind of request you are sending. That same endpoint URL also names the model, so a cURL request leaves `model` out of the body.